One organization runs two services on Claude Opus 5, the first sending `"global"` requests and the second sending `"us"` requests. On the Start usage tier, the pair together gets 1,000 requests per minute, not 1,000 each. The Claude API counts both streams against the same rate limit pool, whichever value appears in `inference_geo`. Developers writing C# or Go know that parameter as `InferenceGeo`, and those writing Java or PHP know it as `inferenceGeo`.